Retrieving the user profile stays on a platform's schedule after a customer who applied to Anthropic for Enterprise Frontier Safeguards (EFS) is onboarded. In the Python SDK, the call looks like this:

```python
client = anthropic.Anthropic()

profile = client.user_profiles.retrieve(profile_id)
```

The platform checks the `storage`, `cmek` and `human_review_exemption` feature statuses, and it may use EFS for that customer only while all three remain `active`. To end EFS for the customer, the platform moves their traffic.